A high school science teacher is building a shortlist of public add-ons to try with Claude over the summer. For each candidate he keeps a spreadsheet row, and he'd like one column that records how Claude's directory classifies it.

Claude's Plugins page gives him that value. Public plugins in the directory carry one of two labels: Verified or Community. He clicks "Plugins" in the sidebar, browses the public plugins, and copies down whichever label each one shows.

These labels are part of the unified Plugins page, which combines plugins, skills, and connectors. On an individual Free, Pro, Max, or Ultra plan he can see it now. A school account on a Team plan would get it gradually starting November 30, 2026, and one on Enterprise in the weeks that follow.